Tracking real estate transactions, sending documents out for e-signature, and keeping checklists and commissions moving are the jobs that one plugin in the Claude marketplace says it is used for. Its listing on claude.com explains that these jobs run through a connected integration. Both the plugin and that integration carry the name BoldTrail BackOffice.